When a Claude Managed Agents agent lists a skill in its `skills` array without saying which release it wants, the reference defaults to `"latest"`. A developer who needs one particular release supplies a specific version number instead. That choice is open for both kinds of skill, `type: "anthropic"` and `type: "custom"`, so it is a mistake to treat it as something only custom skills offer. The optional field that holds either value is `version`.